Kofi drives between plumbing jobs all day and does nearly everything on his phone. He has a Pro plan and an MSN email address, and he wants Claude to look up customer emails while he is out, without signing in to Microsoft each time.

The Microsoft 365 connector needs only one sign-in. A Microsoft account is connected once, and Claude can then use it in any conversation where the connector is turned on. The first step has a condition for Kofi: a personal Microsoft account on a Free, Pro, Max, or Ultra plan has to be connected using Claude on the web. After he has done that, he can also use Microsoft 365 in Claude for iOS and Claude for Android. On the road, he turns the connector on in the conversation and asks about the email he needs.